Waiting is the right response while the Zoom Meeting SDK for Web is reconnecting to a meeting, a state reported as `4000` RE_CONNECTING. After a disconnection, a network check and an attempt to rejoin are suggested (`4001` DISCONNECT). A bad join parameter means reviewing every required field (`4003` INVALID_PARAMETER). A user who is already a participant triggers `4008` PARTICIPANT_EXIST, and an internal server error that warrants a retry is `4009` SERVER_ERROR. These connection errors are described in the error-code reference of the Zoom plugin for Claude.